Fatima, a freelance developer building a chatbot for a garden center with the Claude API, has scored her first prompt against a set of sample questions. She now has an idea for better wording and is tempted to try it on a single question and ship it.

The fifth step of a prompt evaluation workflow, changing the prompt and repeating, calls for more than a spot check. With a baseline score in hand, meaning the average grade her first prompt earned, she modifies the prompt and runs the entire process again. That means merging each sample question into the revised template, sending the prompts to Claude, passing the question and answer pairs to the grader, and averaging the scores. Comparing the new average with the baseline shows whether her change improved performance.